**Expressing $500.00 in a spend limit approval**

To give a member a $500.00 per-user limit while approving their spend limit increase request through the Claude API, the figure is written as `"50000"`: a count of cents, in quotes, as a non-negative integer with no fractional part. Cents apply to USD, and other currencies use their own minor unit. The number states the member's new per-user spend limit, and it goes in the `amount` body parameter of the Approve Spend Limit Increase Request endpoint.

```json
{
  "amount": "50000",
  "period": "monthly"
}
```